A status line script in Claude Code that needs prompt cache statistics can get them from the `prompt_cache` object. Its values match those on the `Prompt cache (main)` line of `/usage`, a line that requires v2.1.251 or later and covers only the main conversation. Whichever provider or gateway the session uses, that line functions, since its counts are drawn from the cache token fields that the API returns in responses.